A developer trying a beta Model Context Protocol (MCP) SDK who wants to know which specification release it targets, what works, what is known to be missing, and where feedback goes will find those answers in the beta's release notes. For SDK versions, conformance results, gaps, their owners, and when they are expected to be resolved, there is a public record that release managers and SDK maintainers keep current together: the SDK readiness summary.